A memory path is the location of a memory inside a Managed Agents memory store, and the `path` parameter of the beta Update a Memory endpoint on Amazon Bedrock requires a specific structure. The path starts with `/` and is made of 1 to 20 segments. No segment may be empty, and no segment may be `.` or `..`. Paths are case-sensitive, so `/Notes/todo.md` and `/notes/todo.md` are different paths.